**I'm trying to estimate how many user profiles our EFS rollout needs. What does the number depend on?**

It depends on each offering's classification. On Claude Platform, whether an offering is promptable or non-promptable sets two things: which end customers it can serve, and how many user profiles you need. The rules for Enterprise Frontier Safeguards (EFS) are in Anthropic's requirements for promptable and non-promptable offerings, so classify first and then apply the requirements for that kind.

Promptable means that your customers give Claude open-ended instructions and get open-ended output. Non-promptable means that your product reliably limits one or both. A product with a fixed recap and an open chat has two offerings, and the chat is promptable even though the recap isn't. For EFS on a cloud platform, including Claude Platform on AWS, start with those same requirements.